**Glossary: five fields in a Claude Messages API tool call**

These entries cover the JSON fields that appear when Claude calls a tool through the Messages API. The examples come from a `get_weather` exchange with `claude-opus-5-6`.

**`input_schema`.** One of the three parts of a tool definition, beside `name` and `description`. It describes the arguments that the tool accepts. This schema makes `city` a required string:

```json
"input_schema": {
  "type": "object",
  "properties": { "city": { "type": "string" } },
  "required": ["city"]
}
```

**`input`.** The object inside a `tool_use` block, which is Claude's call to a tool. It holds the arguments that Claude chose for the tool given in `name`. Asked "What should I pack for Lands End today?", `claude-opus-5-6` called `get_weather` with `{ "city": "San Francisco" }`.

**`tool_result`.** The content block type that carries a tool's output back to Claude. It travels in a message with the `user` role and has `type`, `tool_use_id` and `content`. A plain string works as `content`, such as `"Morning fog, then sun. High of 64°F, wind 15 mph."`.

**`tool_use_id`.** The field that pairs a result with its call. Its value is copied from the `id` of the `tool_use` block, here `toolu_01T1x1fJ34qAmk2tNTrN7Up6`. The response also has a message `id`, `msg_014p7gG3wDgGV9EUtLvnow3U`, and that value is not the one to copy.

**`stop_reason`.** The response field that tells your code what comes next. With `"tool_use"`, another request is due. With `"end_turn"`, the loop has finished. The API has further stop reasons beyond these two.